**Got a 429 sending a tool result. Safe to retry, or could it be applied twice?**

Retry it. In a Claude Managed Agents session (beta, header `managed-agents-2026-04-01`) with async tools, where the agent keeps working while calls are open, resending is the correct response when a result request fails with a network error, a 429, or any 5xx status.

Two properties make that both necessary and safe. The call goes on waiting until it has a result, so giving up leaves it open. And if your first `user.custom_tool_result` did get through despite the error, the second one has no effect on the call. Send the result you already have; the tool itself should run only once per call.